On long tasks with many steps, Claude Fable 5.2 doesn't always finish the job within one turn. The early ending takes one of three forms: the model lists the work that remains, offers to continue, or stops at an ordinary obstacle. Effort, the parameter that controls thinking depth, affects the frequency, and unfinished turns occur more often at `low` and `medium`. The behavior shows up with no code change, so check for it when carrying prompts over to this model.